**Q: I've got a messy first draft of a report sitting in Word, and honestly it's nowhere near ready to send. I'd love some AI help getting it into shape, but I don't want to juggle apps. Does Anthropic have anything for that?**

Yes, Claude for Word fits this job. You can use it to take a rough draft and turn it into a polished, finished document without leaving Word. Because Claude for Word works with you directly in your document, your report can go from its messy first version to its final form in the same application where you wrote it, with no switching to another app along the way.